The `STATIC_ELECTRIC_CAR_INSURANCE` block describes what Acme's electric car policy adds beyond standard coverages. It is one of the fixed-context strings in the prompt of Anthropic's Python support chatbot example for the Claude API. The additions include protection for battery systems and for home charging equipment. This excerpt leaves out the block's closing paragraph:

```python
STATIC_ELECTRIC_CAR_INSURANCE = """
<static_context>
Electric Car Insurance:
Our specialized electric car insurance goes beyond traditional auto coverage,
offering tailored protection for your high-tech investment. In addition to standard coverages, we offer:
- Safeguarding expensive battery systems
- Covering home charging equipment
- Adapting to the rapidly evolving world of electric vehicles
</static_context>
"""
```